**Q: If Claude edits my QuickBooks, where does the record live, and how would I work out later why an entry changed?**

A: Your books stay in QuickBooks, and actions you take with the QuickBooks in Claude plugin are recorded there, so everything remains in one place. To trace an entry, use its traceable ID, which links each change to the conversation behind it. Following that link shows what Claude proposed and what you approved. You also control access: you choose what to share with Claude, and you can disconnect the plugin at any time. Anthropic launched the plugin, built in partnership with Intuit, on December 8, 2026.